**Large output, small `max_tokens`, several rounds**

When the text a turn must produce is many times the `max_tokens` value, or takes much longer to write than the server timeout permits, one continuation may not cover what remains. The request that continues the turn is able to pause again, and another must follow it. Applications on the Claude API should handle this as a repeating step and not as a single retry. The feature at work is Resumable Messages, which is in beta.